The method `streamStream()`, reached through `$client->beta->sessions->events` in Anthropic's PHP SDK, connects to the live server-sent event (SSE) feed of one Claude Managed Agents session. Its first argument is the session ID. It also requires a streaming transporter, meaning an HTTP client that streams the response instead of buffering it, supplied in `requestOptions`. Without that option the call never returns.

```php
$streamingClient = new GuzzleHttp\Client(['stream' => true]);

$stream = $client->beta->sessions->events->streamStream(
    $session->id,
    requestOptions: ['transporter' => $streamingClient],
);
```